**`agent` argument of `anthropic_beta_deployment`**

The `agent` argument of an `anthropic_beta_deployment`, a resource in the Anthropic Terraform provider, names the agent that the deployment uses and, optionally, its version. With `version` referencing the agent resource as shown, an apply that changes the agent also moves the deployment to the new version. If you omit `version`, the deployment stays on its current version when the agent gets a new one.

```hcl
agent = { agent = { id = anthropic_beta_agent.reporter.id, version = anthropic_beta_agent.reporter.version } }
```